Every morning a bakery owner runs a short Python script and would like it to finish by printing a slogan for the chalkboard. The script asks one question, waits, and shows the answer.

A synchronous call with the Anthropic Python SDK does this. Create an `Anthropic` client and call `client.messages.create` with `max_tokens`, `messages` and `model`:

```python
from anthropic import Anthropic

client = Anthropic()

message = client.messages.create(
    max_tokens=1024,
    messages=[{"role": "user", "content": "Write a slogan for rye bread"}],
    model="claude-opus-5-6",
)

for block in message.content:
    if block.type == "text":
        print(block.text)
```

The reply sits in `message.content` as blocks, each with a `type`. The loop picks out those whose type is `"text"` and prints their `text`. The client takes its API key from the `ANTHROPIC_API_KEY` environment variable by default, so none appears in this code.